**My executor wraps each desktop action in try/except and moves on to the next when one throws. A teammate flagged that in review. Who's right?**

Your teammate is. In a computer use batch action, where Claude returns several `tool_use` blocks from `computer_toolset_20260801` in one Messages API response, run the blocks sequentially in the order they appear in `content`. At the first failure, stop and leave the rest unexecuted.

The reason is that later actions usually depend on earlier ones. Suppose the batch is a `left_click` at `[640, 60]` followed by `type` with `"pictures of cats"`. The `type` enters its text into whatever the click focused, so it relies on that click having worked.

Stopping execution doesn't mean staying silent. Every `tool_use` block still needs a `tool_result`, including the failed block and the ones you skipped.